# Decision guide: what a CMEK region status tells a monitor

CMEK stands for customer-managed encryption key. In the Claude API's Google-managed data controls, a beta feature for Claude on Google Cloud's Agent Platform, an enabled `cmek` control reports a status per region. Use the status `type` to decide what a monitor should display.

| `type` | What it establishes |
|---|---|
| `not_configured` | The region has no key set. |
| `pending` | The key is being validated, or it passed and is not yet applied. |
| `active` | The key passed validation and the region applies it. |
| `failed` | The region stopped retrying validation before the key passed. |
| `suspended` | Anthropic withdrew or paused its approval of customer-managed keys for the profile, so the region does not apply the control. |

Show `suspended` separately from `failed`. One reflects Anthropic's approval for the profile, and the other reflects validation of a key.

An `active` region needs a closer reading, and three fields answer different questions:

- **Did Google Cloud KMS refuse the key?** Read `error`. A string explains why KMS refused the region's latest use of the key. A `null` means that the region has no refusal to report, and it is not evidence that the key works.
- **When did KMS last answer successfully for this key?** Read `last_checked_at`. It is `null` when the region has no such time to report.
- **When did the region last enter this state?** Read `validated_at`, the time that the status last became `active`.

Parse `last_checked_at` and `validated_at` as RFC 3339 date-times.